The SDK session tool runner for Claude Managed Agents, available in Python, TypeScript and Go, executes an application's custom tool calls, meaning calls to tools that your code runs instead of Anthropic. It does not make approval decisions. Whenever an `agent.custom_tool_use` event carries an `evaluated_permission` of `ask`, your own event loop has to allow or deny that call with a `user.tool_confirmation`. An `ask` is not limited to tools set to `always_ask`, because the `auto` permission policy can return it as well.